When output speed matters more than cost, a Claude Opus 5.6 workload on Google Cloud has an option that launched on December 21, 2026. It reached both forms of Claude Models on Google Cloud, Anthropic managed and Google managed, and it carries premium pricing. With the Google managed form, prices come from Google Cloud and the setting is part of a Messages API request. The option is fast mode, and this setting requests it:

```json
"speed": "fast"
```